**`GetRotation()` gives me 270 on some Zoom frames. Which OpenCV constant goes with that, and what about the other angles?**

A value of 270 maps to `cv::ROTATE_90_COUNTERCLOCKWISE` in the Zoom plugin's Windows raw video capture guide. The guide passes a frame's rotation value, in degrees, to a helper built on `cv::rotate`. There, 90 maps to `cv::ROTATE_90_CLOCKWISE`, 180 maps to `cv::ROTATE_180`, and any other value, including 0, leaves the image unchanged:

```cpp
cv::Mat RotateImage(cv::Mat& image, int rotation) {
    cv::Mat rotated;
    switch (rotation) {
        case 90:
            cv::rotate(image, rotated, cv::ROTATE_90_CLOCKWISE);
            break;
        case 180:
            cv::rotate(image, rotated, cv::ROTATE_180);
            break;
        case 270:
            cv::rotate(image, rotated, cv::ROTATE_90_COUNTERCLOCKWISE);
            break;
        default:
            rotated = image;
            break;
    }
    return rotated;
}
```